Two engineers share a deployment server that asks which environment to release to. Farah starts a cloud coding session and closes the tab, expecting her teammate to answer the question.

The question is an elicitation request, a form or link that a remote Model Context Protocol (MCP) server sends during a tool call. On specification version 2026-07-28, Claude Code on the web (claude.ai/code) shows it to the person who owns the cloud session and has it open, so Farah should keep her session open. Threads in Claude Code projects, on the web and in the Claude desktop app, show it to the project owner with the thread open, if the thread runs on infrastructure that Anthropic manages. Those threads follow the Claude Code on the web limits: 64 fields, 256 options in a choice, and a planned 60 seconds from the tool call's start.